**How many tokens a picture uses**

An image 1400 pixels wide and 700 pixels tall counts as 1250 tokens in a Claude API request. That figure comes from the dimensions: divide the width by 28 to get 50, divide the height by 28 to get 25, and multiply. A division that does not come out even is rounded up first. Written out, this is Claude's image token formula:

```
tokens = ⌈width / 28⌉ × ⌈height / 28⌉
```